A two-person infrastructure team at a games studio wants to keep things tidy by using a single address for everything: the front door through which Claude calls internal services, and the identifier of the server that issues access tokens.

Claude Tag's **Federated agent access** doesn't allow that. One address can't be both a gateway and an authorization server's token endpoint or audience (the value that names the server a token is for). The reason is replay: a token sent to the gateway could be replayed to the authorization server as a grant.

Both dialogs enforce the rule. **Connect an authorization server** rejects an address already connected as a gateway, and **Connect a gateway** rejects one that is a connected server's token endpoint or audience. The team should enter each service's own address, such as `https://gateway.example.com` for the gateway and `https://auth.example.com/oauth2/token` for the token endpoint.